Third-party Model Context Protocol (MCP) servers on a personal machine should run isolated in a container, sandbox or virtual machine (VM), not as bare processes. Their filesystem access should be limited to specific directories, read-only where possible. Directory allowlists set only in a server's configuration are cooperative: a well-behaved server respects them, while a malicious or compromised one can read whatever its process reaches. Enforcement comes from the isolation layer, although a container is not an impenetrable boundary either.